`ccr_slack_channel_joined` is an activity type in the Compliance API feed at `GET /v1/compliance/activities`. It records that Claude's Slack app joined a public Slack channel at the request of an organization administrator. The activity has two Slack identifiers, both strings: `slack_channel_id`, the channel that the app joined (for example "C01ABC..."), and `slack_team_id`.